**Decision guide: does a task fall within the Leeward Product Management Toolkit?**

A product manager browsing the Claude marketplace on claude.com will find a plugin called Leeward Product Management Toolkit. Its listing offers product management (PM) skills, commands and agents and says they are "for the whole job." The questions below match common tasks to the areas that the listing itself names.

*Is the task about understanding the outside world?* Market research and competitive analysis both appear among the plugin's listed areas.

*Does it involve deciding on direction or bringing a product to market?* The listing names strategy, pricing and launch planning.

*Is it about specifying and scheduling what a team builds?* Two listed areas apply here. One is PRDs, meaning product requirements documents, and the other is sprint planning, the selection of work for a team's next development cycle.

*Does it concern goals or reporting?* The toolkit's listing includes OKRs, short for objectives and key results, and it also includes stakeholder updates.

*Does existing work need to be challenged?* Adversarial review, a critique that deliberately searches for weaknesses, is the final area on the list.

A yes to any of these questions places the task among the ten areas that the Leeward Product Management Toolkit claims to cover. A product manager preparing a new feature, for example, might need a competitive analysis, a PRD and a launch plan, and all three correspond to areas named in the plugin's marketplace listing.